Customized outbound caller ID numbers can be managed for Zoom Phone users, with granular OAuth scopes distinct from the site-level ones. The add, remove and list endpoints map, in that order, to the scopes below, and an `:admin` or `:master` ending is also listed for every one:

```
phone:write:user_customized_number
phone:delete:user_customized_number
phone:read:list_user_customized_number
```

This `user_customized_number` family appears in the Users table of the granular scopes reference in the partner-built Zoom plugin, within Anthropic's knowledge-work-plugins repository.